**We have several self-hosted Claude Managed Agents environments on one GKE cluster. How do I see which Agent Sandbox API version each one was installed with?**

Read each install's Helm manifest:

```bash
helm get manifest cma --namespace cma
```

Replace the release name and the namespace with the ones that belong to the environment you're inspecting, and repeat for every environment. In the output, find the `SandboxTemplate` object and read its API version. An install of the sandbox chart that shows `v1alpha1` has to migrate, because GKE's automatic upgrades replace the Agent Sandbox add-on's `v1alpha1` API with `v1beta1`. Also check the stored versions of the cluster's sandbox resource definitions, since `v1alpha1` in either place means that you migrate.